# Worked Example: The First Two Requests for a Tesla Report

This walkthrough follows an analyst using `initiating-coverage`, the skill in Anthropic's anthropics/financial-services repository that produces first-time equity research coverage reports through five tasks. Each step describes what the skill's instructions call for.

**Request 1.** The analyst writes:

```
"Use initiating-coverage, Task 1 for Tesla"
```

Because a specific task is named, the skill tells Claude to run it right away, without asking which task to start with. Task 1 is Company Research, and its only input is a company name or ticker, which the request already contains. The research covers the business, its management and its industry. What the analyst should receive is one Markdown (.md) research document of 6-8K words.

**The pause.** After delivering the document and confirming completion, Claude is to wait. The skill works in single-task mode only, meaning one task per user request, so Claude is not to roll on into the next task or assume that the analyst wants to proceed. This gap is where the analyst reviews the output.

**Request 2.** When ready, the analyst asks explicitly:

```
"Do Task 2 of initiating-coverage for Tesla"
```

Task 2 is Financial Modeling. Its prerequisite is a 10-K filing or access to the company's financials. The deliverable is a projection model in an Excel workbook (.xlsx) containing 6 tabs. Once that file is delivered, the same rule applies again: Claude is to confirm completion and leave Task 3 untouched until a new request names it.

The analyst could have reversed these two requests, since the skill notes that Tasks 1 and 2 can be run in any order.